Spring brings 600 new bouquets to a florist's web shop, each needing a short description. The developer knows how to make a single Claude call in Go but not how to package hundreds of them into one discounted submission.

With the Message Batches API on Claude Platform, the Go SDK call is `client.Messages.Batches.New`. It takes an `anthropic.MessageBatchNewParams` whose `Requests` slice holds one `anthropic.MessageBatchNewParamsRequest` per bouquet. Every entry has a `CustomID` that identifies it and a `Params` with fields such as `Model`, `MaxTokens` and `Messages`.

```go
batch, err := client.Messages.Batches.New(ctx, anthropic.MessageBatchNewParams{
    Requests: []anthropic.MessageBatchNewParamsRequest{
        {
            CustomID: "bouquet-1",
            Params: anthropic.MessageBatchNewParamsRequestParams{
                Model:     "claude-opus-5-6",
                MaxTokens: 16000,
                Messages: []anthropic.MessageParam{
                    anthropic.NewUserMessage(anthropic.NewTextBlock("Describe a tulip and peony bouquet")),
                },
            },
        },
    },
})
if err != nil {
    log.Fatal(err)
}
```

`Params` must be an `anthropic.MessageBatchNewParamsRequestParams`. The familiar `anthropic.MessageNewParams` shares most of its fields but is a different type.